**The Windows message loop guide in the Zoom plugin**

The Windows message loop troubleshooting guide is part of the Meeting SDK skill in the Zoom plugin for Claude, a partner-built plugin in Anthropic's knowledge-work-plugins repository. It addresses Zoom Windows SDK callbacks that do not fire and gives one root cause: the SDK relies on the Windows message pump to dispatch its callbacks. The pump is the application's loop that retrieves and dispatches Windows messages. An application that does not run it leaves callbacks queued, and they are never delivered.